An automatic retry in a school-district enrollment assistant resubmits failed memory consolidations unchanged, and some fail again. Before retrying, the code should check whether the material handed to the job was the problem. These jobs are dreams (Claude Managed Agents, research preview), and each takes a memory store plus 1 to 100 sessions as inputs. Three `error.type` values point at those inputs.

`input_memory_store_too_large` means that the input store is over the pipeline's size limit. `input_memory_store_unavailable` means that the input store was archived or deleted after the dream was created. `input_session_unavailable` means that one of the input sessions was deleted after creation.

For the last two, look for whatever removed the store or session while the dream was `pending` or `running`, since the dream itself never deletes its inputs. Other error types exist, such as `timeout`, and the list is non-exhaustive.